Connector permissions are where a team controls what runs in Anthropic's knowledge-work-plugins sales plugin. Each connector, meaning a link to a tool such as a CRM or email, can allow, ask or block each of its tools. The plugin's README says the skills never go beyond those settings. If a write tool is blocked, the skill keeps working and hands the person a checklist to apply by hand.